**Q: In-app Google sign-in, Claude Code. What should `/status` show, and does my scopes field affect it?**

A: When your Enterprise Admin Console connection uses in-app Google sign-in, where the developer signs in to Google Cloud from Claude Code with `/login`, look at the **Google Cloud sign-in** row of `/status`. It shows three things: `signed in`, `accounts.google.com`, and the developer's Google account.

The scopes field does affect the last item. If you filled in **Google OAuth scopes** on the console's **Connection** page, the row shows the account when your scopes include `openid` and `email`. So if you set your own scopes and the account is missing from the row, check that the list has both.